Reviewing a teammate's frame recorder for the Zoom Video SDK on Windows, a tech lead at a webinar company asks how cleanup should be ordered and what happens when an attendee leaves mid-session.

The Raw Video Capture example in the partner-built Zoom plugin (Anthropic's knowledge-work-plugins repository) gives a pattern. `StopCapture` looks the user up in two maps, `m_pipes` for raw data pipes and `m_captures` for capture delegates, the objects that receive frames. It calls `unSubscribe` on the pipe first, then deletes the delegate and erases both entries. The `onUserLeave` callback calls `StopCapture` for each departing user, and the destructor of `MyDelegate` deletes any remaining captures.

```cpp
auto pipeIt = m_pipes.find(user);
auto captureIt = m_captures.find(user);
if (pipeIt != m_pipes.end() && captureIt != m_captures.end()) {
    pipeIt->second->unSubscribe(captureIt->second);
    delete captureIt->second;
    m_pipes.erase(pipeIt);
    m_captures.erase(captureIt);
}
```